Tomasz maintains a Ruby Model Context Protocol (MCP) server for a bike-courier company. He already describes each tool's arguments formally, but the fields that come back are listed only in a code comment, and he wonders where they are supposed to be declared.

The Ruby MCP SDK (1.6.0 or higher, Ruby 3.4 or higher) has a class-level declaration for this: `output_schema(...)`. It sits in a class that subclasses `MCP::Tool`, next to `input_schema(...)`, and takes the same JSON Schema-style `properties:` and `required:` keywords. This excerpt is shortened from the MCP weather tutorial's forecast tool:

```ruby
class GetForecast < MCP::Tool
  tool_name "get_forecast"

  output_schema(
    type: "object",
    properties: {
      latitude: { type: "number", description: "Latitude the forecast is for" },
      longitude: { type: "number", description: "Longitude the forecast is for" }
    },
    required: ["latitude", "longitude"]
  )
end
```

Once a tool declares an output schema, it must return structured content that conforms to it. Only error results are exempt from that validation.